Scope decides how an extra request header is added to Claude API calls in C#. If the header belongs on all traffic from one client, the Anthropic C# SDK accepts it through `ClientOptions.ExtraHeaders`. If it belongs only on a duplicate of a client that already exists, `WithOptions` creates that duplicate. An object initializer on the client itself is a compile error.

```csharp
// Does not compile:
// new AnthropicClient { ExtraHeaders = ... }

// Compiles, and covers every request:
AnthropicClient client = new(new ClientOptions
{
    ExtraHeaders = new Dictionary<string, string> { ["anthropic-workspace-id"] = "wrkspc_..." },
});
```